The `sql-queries` skill, included in the Data Analyst plugin from Anthropic's knowledge-work-plugins repository, covers "column not found" as the second item in its list of SQL query failures. Its instruction to Claude is to verify the column names against the schema. Two causes are named for checking: typos and case sensitivity. On the second, the skill notes a dialect detail, namely that PostgreSQL is case-sensitive for quoted identifiers.